**Terminal person here. Can I handle Claude plugins without opening claude.ai?**

Yes, through Claude Code, which lets you install and manage plugins from the command line. A plugin is a package of skills, MCP connectors, and commands and agents that you add to Claude as one unit. The command-line steps are on the "Install plugins" page of the Claude Code docs. Be aware that a plugin's agents and hooks can run commands on your computer when Claude Code runs there. Anthropic's checks cover plugins listed in its directory, but they don't cover a plugin you add from a marketplace URL or upload yourself, so add those only from sources you trust.